**When the account team comes before anything else**

Contacting your Anthropic account team, ahead of any retry, handoff to a colleague or clear, is the right move in one specific case in claude.ai. The attestation looked normal, the dialog box let you click **Attest**, and only then did a refusal appear. On the Security posture page, that timing belongs to the message "This control's attestation has a comment that this page no longer shows for your organization."